Players of a text-adventure game spend whole evenings with a narrator powered by the Claude API. The studio scores prompt changes on isolated exchanges: one player action in, one paragraph out. Scores look fine, but nobody has measured what happens two hundred turns into a story.

The mismatch is in interaction shape, meaning whether a test is a single turn, a long conversation or an agentic run. An eval should have the same shape as production. A single-turn eval won't capture effects that only appear in long multi-turn or agentic settings, so the narrator needs cases that are long sessions.

The reverse holds as well. The studio's item-description generator makes one call per item, and a multi-turn or agentic eval would miss its single-turn effects. That feature should be tested with single-turn cases.